A year-over-year view of Zoom Video SDK usage compares matching periods: this year's participant-minutes (all participants' session time combined) from January through the current month, and last year's over those same months. The change is given as a percentage, except when last year's total is zero, in which case the text `'N/A (no prior year data)'` appears. The Zoom plugin's "Minutes Calculation for Billing" guide, partner-built and hosted in anthropics/knowledge-work-plugins, provides this as `getYTDComparison()`, whose return value is:

```javascript
return {
  currentYear: {
    year: currentYear,
    totalParticipantMinutes: currentYTD.ytdTotals.totalParticipantMinutes
  },
  previousYear: {
    year: currentYear - 1,
    totalParticipantMinutes: Math.round(lastYearTotal),
    note: `Same period (Jan-${currentMonth})`
  },
  yearOverYearChange: yearOverYearChange !== null 
    ? yearOverYearChange.toFixed(1) + '%' 
    : 'N/A (no prior year data)'
};
```